**Q: I'm new here and curious. Did MCP invent its contributor roles from scratch, or borrow them from another project?**

The structure is borrowed and adapted. The Model Context Protocol's contributor ladder, defined in SEP-2148, "MCP Contributor Ladder" (created 2026-01-15, status Final), is modeled on Kubernetes community membership structures. It is not a straight copy: the design was adapted for MCP's needs and its stage of development. The ladder itself is the set of roles, responsibilities, and advancement criteria running from first-time contributor through Core Maintainer. If you know how Kubernetes community membership works, you know the inspiration, but the criteria that apply in MCP are MCP's own. SEP-2148 stands as a historical record of the design as accepted.